Event comparison is the Activity Feed technique for finding changes to a Claude Tag proxy rule, which is either a domain entry or the hosts and paths that get a Bundle credential. It has a blind spot: an edit to the text of a path pattern or path prefix doesn't show when `ccr_agent_proxy_rule_created` and `ccr_agent_proxy_rule_updated` events are compared. Read the domain entry or the credential to get the current text. A read-only credential is the exception, because its paths appear only in claude.ai. The Claude Tag API is in beta and available to Claude Enterprise organizations only.